After an upgrade, an agent that browses a museum's catalog application starts asking to magnify parts of the screen. The developer never wrote a handler for that, and the old integration never requested it.

The default changed between versions of Claude's computer use tool. On the `computer_20251124` tool, the `enable_zoom` option defaults to `false`. On the `computer_toolset_20260801` toolset, the `zoom` member, which lets Claude inspect a region at full resolution, is enabled by default.

The developer has two choices. If the environment doesn't implement zoom, a `configs` object in the `tools` entry turns it off and keeps the previous behavior:

```json
{
  "type": "computer_toolset_20260801",
  "configs": {
    "zoom": { "enabled": false }
  }
}
```

The other route is to implement zoom and omit `configs` entirely, which accepts the default and lets Claude zoom. The old `enable_zoom` field cannot be carried over, because the toolset rejects it.